**The Shared with you section of the Plugins tab**

Shared with you is the section of the Plugins tab in Claude's Customize menu where plugins shared by colleagues appear on Team and Enterprise plans. A shared plugin stays grayed out until the recipient enables it. When it is shared with specific people, it shows the sharer's name as owner, and sharing creates a link that opens it for anyone it's shared with. Recipients get the sharer's current version, and the sharer can stop sharing at any time.